**`@Claude !status` in a Claude Tag channel**

`@Claude !status` is a command for Claude Tag, which covers Claude in Slack. The Claude Code 2.1.292 release (October 6, 2026) improved what it reports in a channel. The reply was changed to say when Claude has stopped reading the channel's untagged messages, to give the reason, and to note that an @-mention starts it reading again.

```
@Claude !status
```